Because Claude Code Projects are in beta, one kind of Enterprise custom role needs an extra step before its members can have Claude coordinate their work as parallel threads. At **Organization settings > Roles**, open the role and turn on the **Projects** permission directly. The roles this applies to are those set to the **All generally available** option.